**Changed my mind mid-delete: can I point a workspace at a "Deleting" destination?**

*We started removing a storage destination for Enterprise Frontier Safeguards, and now another team wants to use it. The Console row says Deleting.*

No, a destination in that state can't be used. In the Claude Console, **Deleting** means Anthropic is finishing a delete of that storage destination. The status applies to customer-owned storage for Enterprise Frontier Safeguards (EFS, in beta) on both Amazon S3 and Google Cloud Storage. It differs from **Draining**, which marks a bucket that no workspace uses now but one used earlier, and from **Ready**, which marks a bucket that passed **Test setup** and that no workspace uses.